Devraj administers workstations at an architecture firm. The drafting staff should be able to ask questions in a chat window, while the coding tool is meant only for the two developers who maintain the firm's internal scripts. He wonders whether handing out one app means handing everyone everything in it.

It doesn't. The firm uses Claude Desktop through AWS, and in Anthropic's beta of Claude Desktop on AWS, Google Cloud, and Microsoft Foundry, announced June 22, 2026, the app contains three surfaces, meaning its three separate tools: chat, Claude Cowork, and Claude Code. Each surface has its own policy key, a setting that controls that surface apart from the others, so the organization decides who gets what. Devraj can use the chat key to give chat to the drafters and the Claude Code key to limit Claude Code to the developers, then decide on Cowork separately.